A freelancer has promised a language school a working demo by Friday: students open a web page and land in their teacher's Zoom meeting, shown within the school's design. He wants the shortest checklist that gets there.

The "Custom Meeting UI (Web)" guide in the partner-built Zoom plugin, from Anthropic's anthropics/knowledge-work-plugins repository, gives a five-step minimal flow using Meeting SDK Component View, which renders a meeting inside the page:

1. Create a backend signature endpoint.
2. In the browser, create one `ZoomMtgEmbedded` client instance.
3. Initialize it with a real DOM container, meaning an actual element on the page.
4. Join using the backend-generated signature plus meeting credentials.
5. Handle join/init errors explicitly in UI state.

The server work comes first, since joining needs its signature. The last step means that failures from `client.init` or `client.join` are reflected in the interface state.